A wine importer plans to leave a Ruby script running unattended while it writes tasting descriptions for several thousand bottles with Claude Managed Agents. The developer signed in from her terminal with `ant auth login`, the sign-in command of Anthropic's `ant` CLI, and assumes the script will refresh that sign-in by itself.

It will not. Through at least version 2.22.0 of the `anthropic` gem, the Ruby client never renews an `ant auth login` sign-in. The client can read the profile as a credential, but a long job cannot count on it for renewal.

The profile is only one of three sources that the client resolves. She can set the `ANTHROPIC_API_KEY` or `ANTHROPIC_AUTH_TOKEN` environment variable instead, and the code stays the same:

```ruby
require "anthropic"

client = Anthropic::Client.new
```